**An update arrived while sessions were sitting idle**

Felix, a game developer, keeps several Claude Code background sessions around for different branches. Whenever Claude Code updates itself, he follows a checklist he wrote: stop the idle sessions, stop the service behind them, and start everything again on the new release.

That checklist duplicates built-in behavior. The supervisor is the background service that runs the sessions listed in agent view (research preview). After an auto-update, it restarts itself onto the new version and moves idle sessions over in the background.

Felix can check on the switch with `claude daemon status`, which reports the supervisor's version and warns when it differs from the `claude` he invoked. To move running sessions onto the updated binary himself, he has a separate command:

```bash
claude respawn --all
```